**When Anthropic reports a prompt caching multiple for its SWE-bench Pro runs, did it rerun everything with caching switched off?**

The multiples come from re-pricing, not from new runs. Anthropic took the recorded token counts of its Claude Opus 5.5 and Claude Sonnet 5.5 runs over 478 coding problems and priced them two ways:

- **Uncached cost:** every input token at the input price, with output tokens unchanged.
- **Metered cost:** the way a customer's organization is metered, with each request's prior prompt as a cache read and its new tokens as a 5-minute cache write. A task's first request is priced as a cache write.

The caching factor is the first figure divided by the second. A factor of 3.3, for example, means the same tokens would cost 3.3 times as much uncached.